**Five hundred essays handed in at midnight**

Students on a writing-practice platform tend to submit just before the deadline, and the backend asks the Claude API for feedback on every essay the moment it lands. During one such rush, many calls return HTTP 529 (`overloaded_error`), the response the API gives under high demand or at service capacity.

The first remedy is retrying with exponential backoff, where each wait is longer than the one before. Three further measures are worth considering:

- **Queue the requests.** Essays go into a queue, and a worker sends them to the API from there.
- **Spread them over time.** Feedback promised for the next morning does not have to be requested at midnight.
- **Use a different model.** Haiku is often less loaded, though "often" is no guarantee.

The team picks a queue that drains through the night and keeps Haiku as a second option.